Finding out whether a Claude Code plugin agent fires when it should takes a test scenario. The agent is written with specific triggering examples, and the tester then words a test much as those examples are worded. Two checks follow: that Claude loads the agent, and that the agent delivers the functionality expected of it. This procedure is the "Test Triggering" advice in the plugin-dev toolkit's agent-development skill.